A school administrator was about to set up an AI tool to draft safety paperwork, then worried that staff would stop thinking through the hazards in their own buildings. YMCA South Australia faced a similar choice in Children's Services, where each site has a handful of risk assessments that must meet criteria from legislation and also fit the physical location.

Anthropic's case study on the nonprofit describes a custom skill, a way of encoding organizational knowledge and procedures for Claude, built with some context and a few examples. It reads the draft, compares it to the legislation, judges whether the controls are specific enough to that site, and returns coaching questions about the gaps. Regan Marshall, IT Manager at YMCA South Australia, saw this distinction as important: Claude reviewed the assessment and coached the site director on what to fix, and it did not produce the assessment.